Why do replies through one model gateway arrive progressively while those through another don't? On a self-hosted Claude Managed Agents server with the `gateway` provider, the cause can be a default tied to the request format. Gateways set to `anthropic-messages` get streamed calls unless you turn them off. Gateways set to `bedrock-invoke` or `vertex-raw-predict` get them only if you opt in. To override either default, set `inference.gateway.streaming` in the settings file; its environment variable is `CMA_INFERENCE__GATEWAY__STREAMING`.